Will an agent overwrite a `data.csv` that was uploaded for it to analyze? In Claude Managed Agents (beta), it cannot. The upload keeps its contents whatever the task asks for, even if the agent is told to drop rows or rename columns. The reason is the way mounting, the step that places an uploaded file in the session's sandbox, works: the agent gets read access only, because mounted files are read-only copies.